**Can I just paste my Instagram caption onto LinkedIn if the picture's the same?**

Anthropic's social-content-engine skill, in the Small Business plugin, says the caption should change. When content is repurposed across channels, three things travel: the photo, the brand treatment and the core claim. Three things do not: caption length, hashtag count and the register, meaning the tone and style of the writing. The skill calls LinkedIn copy that reads like an Instagram caption "the tell that a post was pasted across channels." For LinkedIn, its guidance is to reframe the caption to the business outcome and use no hashtags, while the photo and the core claim stay the same.